**`group.slack_channel_id` in Get Token Usage By Dimension**

`group.slack_channel_id` holds the Slack channel that a row's usage originated from, for example `C0123ABCDEF`, in responses from the Claude API's beta endpoint `GET /v1/organizations/analytics/usage`. It is populated only when `slack_channel_id` is in `group_by[]`. Three cases produce a null: usage outside Slack, some Claude Tag (Claude in Slack) usage that has no channel recorded, and usage recorded before channel attribution was enabled. The endpoint is unavailable to organizations with HIPAA readiness enabled.

```bash
curl -G https://api.anthropic.com/v1/organizations/analytics/usage \
    -H 'anthropic-version: 2026-10-21' \
    -H 'anthropic-beta: analytics-usage-cost-2026-08-24' \
    -H "Authorization: Bearer $ANTHROPIC_API_KEY" \
    -d 'starting_at=2026-09-01T00:00:00Z' \
    -d 'group_by[]=slack_channel_id'
```